**Answer order under Managed Agents async tools**

Async tools in Claude Managed Agents, turned on when a session is created, allow a client to answer tool calls while the session status is still `running`. The answers can go in any order, so a later call may be answered before an earlier one. A client should not wait for more calls to arrive before replying, because the server can hold back a call until the client has answered others.